Custom claims in Okta are an optional way to match a workload on something other than its Client ID in Claude API Workload Identity Federation. Add the claim to the access token in the **Claims** tab of the Okta authorization server. The Anthropic federation rule can then match on it in either of two ways: the `claims` map, or a `condition` written in Common Expression Language (CEL).